Buyers of a smart thermostat often finish a support chat and then email to ask where the wiring guide is. The chat runs on Claude, and the developer's first idea is to count how many replies contain a link and push that count toward every reply.

A better-fitting metric is citation provision relevance, which tracks two things about the links or sources Claude offers: how frequently they appear and how relevant they are. Its suggested target is relevant sources in 80 percent of interactions where additional information could be beneficial. The base for that percentage is only those interactions, not all chats. So the developer first marks the conversations where further reading would help, such as wiring questions, and then checks how many of them included a relevant source. A link to an unrelated page does not meet the relevance test.